Choosing a mode for Claude Code's built-in command sandbox happens in the sandbox panel. That sandbox, known as the sandboxed Bash tool, uses operating system primitives to limit what Claude's Bash, PowerShell, and Monitor commands can touch on disk and over the network, and it is unavailable on native Windows. To bring up the panel and select a mode, run this command in Claude Code:

```text
/sandbox
```